**Do long-running tool calls (`status: "running"` results) get stored somewhere while they wait?**

That depends on whether the conversation uses a message thread. Async tools on the Claude API, meaning `/v1/messages` requests with the wait tool or with `status: "running"` tool results, add no storage of their own when no thread is involved. They're eligible for zero data retention (ZDR), both Legacy ZDR and the beta Enterprise Frontier Safeguards (EFS ZDR), but not for HIPAA readiness. Message threads (requests with `thread`) aren't ZDR eligible. If you run async tools on one, the thread's retention governs the entire conversation, and that includes the calls still running.